A coordinate can have the right type and still point off the display, and the Anthropic Python SDK will pass it to your desktop driver, because for the beta computer toolset (`computer_toolset_20260801`) it validates only the types in `input`. Checking values falls to the driver. Clamping an off-display coordinate is the wrong response; the call should be rejected. The same goes for a `duration`, `repeat` or `scroll_amount` that the backend should not honor. In each case the driver raises `ToolError`, imported from `anthropic.tools`.